Whether Claude issues its tool calls in parallel is under the developer's control on Claude Platform. An application with several tools can have parallel calls enabled, and an application that does not want them can have them disabled. Both choices belong to one feature, which goes by the name parallel tool use. That name is the one to look up for enabling, formatting, disabling or troubleshooting parallel tool calls from Claude.